A data retention exemption authorizes the use of Claude Fable or Claude Mythos models under Legacy ZDR, but it has a limit in the Cyber Verification Program. At this time, for the program, the exemption doesn't cover requests that a third-party product sends from its vendor's account. The limit applies even when the people using the product, such as a coding tool, are the organization's own staff.